Whether someone opens Claude in a browser at claude.ai, on the desktop app or on a mobile app, they pick between two ways of logging in to their account. A person who wants to use their Google credentials clicks "Continue with Google." A person who would rather receive a login link by email types their address and clicks "Continue with email."